A video game developer is accused of selling merchandise it has never sold, and its counsel wants to shut the matter down without a lawsuit. The cease-desist skill in Anthropic's ip-legal plugin (claude-for-legal repository) calls this option C, respond firmly (reject). It fits when the sender's claim is weak, overbroad or factually wrong and the recipient wants to close it down without litigating.

The skill names a tradeoff: a firm rejection locks in a position, and if the claim is in fact colorable, the response becomes an exhibit. The next step is to draft a response letter, which can be run through send mode reframed as a response:

```
/ip-legal:cease-desist --send
```

When receive mode recommends responding firmly, Claude is told to offer this chain, pre-populated with the response context.